A mentor at a university incubator read about new perks for young companies building with Claude and planned to tell his student founders to apply right away. Before sending that email, he needs the follow-up. Anthropic announced expanded Claude Startups member benefits on October 6, 2026, and then added an update dated October 13, 2026: "Our current cohort is now full, and we're not accepting new applications right now."

So as of October 13, 2026, a week after the expansion was announced, his students could not submit new applications to Claude Startups. An accurate email would say that the cohort was full on that date and that Anthropic described the halt with the words "right now."